Forcing Claude Code's Bash tool to run inside a sandbox is marked for only one of the three example configurations compared in the anthropics/claude-code settings README. The same file also stops users and projects from defining their own permission `allow` / `ask` / `deny` rules. It leaves out two restrictions that the lax and strict examples both apply: disabling `--dangerously-skip-permissions` and blocking plugin marketplaces. The file is `settings-bash-sandbox.json` in `examples/settings`, a community-maintained sample whose correctness users must check for themselves.